# Worked example: editing a newsletter in the Claude apps

Priya writes a monthly newsletter for a cycling club and wants Claude's help without burning through her plan's message allocation.

Her first attempt was expensive in messages. She pasted the opening paragraph and asked Claude to improve it. Clarifying who the readers were took another message, and tone took a third. She then sent the remaining paragraphs one at a time.

For the next issue she changed three things.

**She set up a project.** When starting it, she uploaded her core working documents, a style sheet and two past issues, to the project knowledge section. Documents uploaded to a project are cached, and when she references them again while they are still cached, those portions count less against her usage limits than new content would.

**She wrote a full brief.** For writing assistance, Anthropic recommends outlining the requirements, the target audience and the key points comprehensively. Her message began:

> Requirements: about 600 words, friendly tone, follow the style sheet in this project. Audience: club members, many of them beginners. Key points: the spring ride schedule, the new meeting place, a call for volunteers.

**She sent the whole draft at once.** Below the brief she pasted the entire newsletter. A text that needs editing should go to Claude in one message and not be broken into pieces.

One limit applies to her monthly rhythm. Caches expire after a period of inactivity, so when she returns to the project after a long break, her first message counts the uploaded documents in full again.